Halfway through the afternoon, a toy maker drops a whole product line from its holiday range. Packaging copy for those toys is already being generated by Claude in the background, and shutting down the developer's laptop script is not a request to stop that work.

The Message Batches API on Claude Platform has a cancel call for this. In the TypeScript SDK it takes the batch's `id`:

```typescript
const cancelled = await client.messages.batches.cancel(messageBatch.id);
console.log(`Status: ${cancelled.processing_status}`); // "canceling"
```

The call returns the batch, and its `processing_status` reads `"canceling"`. The code that later reads `client.messages.batches.results(messageBatch.id)` also has to expect canceled requests, so its `switch` on `result.result.type` includes a case for them beside `"succeeded"`, `"errored"` and `"expired"`:

```typescript
case "canceled":
  console.log(`[${result.custom_id}] Canceled`);
  break;
```

The batch status is spelled `"canceling"` and the result type `"canceled"`.